`history.md` is the event log that the regulatory-legal plugin's matter-workspace skill (anthropics/claude-for-legal) seeds for each matter. It is append-only and keeps the most recent entry at the top. Its first entry is a dated "Matter opened" record noting that intake was completed, the slug, active status, and any initial context worth preserving beyond `matter.md`.

```markdown
# History: [Client] — [short description]

Append-only event log. Most recent at top.

---

## [YYYY-MM-DD] — Matter opened

Intake completed. Slug: `[slug]`. Status: active.
```